# Decision Guide: Shaping a Public Type or Method in the Anthropic SDK for Rust

These questions follow the public API rules in the CLAUDE.md of Anthropic's anthropic-sdk-rust repository.

**Does the type require two or more values?** It gets a `builder()` that sets each value by name, and no `new()`.

**Is its only value a boolean, a date or nullable?** It has no `new()` either.

**Is it a tagged union that callers send?** Each variant taking at most four values, no two of one type, gets a function:

```rust
ContentBlockParam::text("Hi")
```

The spec's `x-stainless-rust-positional-constructor` makes exceptions to these constructor rules.

**Does it have `new()`?** Required values go in as `impl Into<…>`, in the spec's order. Optional values are chained setters, which usually take an `Option` too.

**Is a number or boolean sent?** It takes its exact type, because `true` converts into a number.

**Could it gain a field or variant?** Public structs and enums are `#[non_exhaustive]` or keep their fields private. Enums and unions hold unrecognized values in `Unknown`, or `Other` where the spec allows any text.

**Which traits?** `Debug` on every public type, and `Clone`, `Send` and `Sync` where possible.

**Is it a method?** It takes one argument, its params, leaving room for later optional parameters. The usual form is `impl IntoParams<Params>`, and params that are only read are not cloned. When the body is not JSON, as with an upload, the argument is `Params` or `impl Into<Params>`. The returned future is `Send`.

**Is it new?** It starts as `pub(crate)`, because a public path from the crate root makes it public.